Henrik, a technical writer who also codes, has annotated nearly every line of his patch to the Anthropic SDK for TypeScript and added a usage paragraph to the front page of the repository. He asks whether that much explanation is welcome.

According to the `CLAUDE.md` in anthropics/anthropic-sdk-typescript, the default is no comment. When one is needed, it runs a line or two and states a non-obvious why. A comment never restates the code, narrates its history, records tracked work, or notes what another SDK does.

Public API is handled differently: it gets a doc comment, and when behavior changes, that comment is updated along with any Markdown guide covering the feature.

His usage paragraph has to leave `README.md`. No documentation is added there. The file's only documentation link is the one to the docs site, and documentation belongs on that site.